The "What you'd try next" list in a `/claude-api hillclimb` final report is offered without waiting for the user to ask, and its entries are concrete. Examples for a Claude-powered app: `effort=medium` looked promising on latency but the prompt was not re-tuned for it; the `summarize` tool description is still vague; the judge could move to `claude-sonnet-5-6`. Ideas that seemed to need a bigger change than the target allowed are included too. If the score did not move, saying so honestly with ideas for more budget serves the user better than a dressed-up marginal gain.